**Q: Unclear result in the single-agent-loop skill. Which tasks get rerun, and how many times?**

Two groups of tasks are picked. One is every task whose score changed in a single rep, meaning one repeat run of that task. The other is every task the change should not touch whose route through the agents changed anyway. The skill, part of Anthropic's single-agent-loop-kit repository, calls four more reps of each "a reasonable start." The rerun covers both the last kept variant and the new one, and this command gives the size of each side:

```text
estimate.py <flow dir> <variant> --only <ids> --reps 4
```

Here `<ids>` stands for the tasks you picked, and the flow dir is the folder that holds one subfolder per variant.